**I assumed fallback credit was generally available, so I planned to call the regular messages method in Python with no extra header. Anything wrong with that?**

Yes. Fallback credit, which bills a retry of a refused request on another model at cache read prices, is in beta on Claude Platform and requires the beta header `fallback-credit-2026-07-01`. In Anthropic's Python SDK, call `client.beta.messages.create` and put the header value in the `betas` list:

```python
client = anthropic.Anthropic()
response = client.beta.messages.create(
    model="claude-opus-5-5",
    max_tokens=1024,
    cache_control={"type": "ephemeral"},
    messages=messages,
    betas=["fallback-credit-2026-07-01"],
)
```

Anthropic's own Python example passes the same `betas` value on the first request and on every retry, using one helper function for all of the calls.